D&B Finance Analytics can be used with Claude to evaluate a credit recommendation and to assess business risk. For the first task, its Claude marketplace listing offers this prompt: "What is the recommended credit limit for [Company Name], and what factors contributed to that recommendation?" For the second, it suggests: "Summarize the financial risk, payment behavior, and predictive risk indicators for [Company Name]." The bracketed placeholder stands for the company being examined. Both uses require a D&B Finance Analytics license.